**Bounding tokens by replacing old images**

Screenshots pile up as a Claude computer use agent works, and the token count grows with them. The simplest cap, according to Anthropic's May 13, 2026 best-practices article on computer and browser use, is to go through the message array ahead of every API call and put a brief stand-in, for instance a text block saying "[Image omitted]", where each older image block was. Only the latest N screenshots survive as images. This technique is known as a rolling buffer.